**Q: Why not let Claude Code work out the architecture as it goes?**

Anthropic's Founder's Playbook for AI-native startups advises against it. Before Claude Code writes a line of production code, the guide recommends using Claude to define and document the architectural decisions: the patterns to follow, the dependencies to avoid, and the tradeoffs being made and why. That document sets the guardrails Claude Code operates inside. Without it, the guide says, each session starts from scratch and Claude Code is forced to infer its own structural assumptions. The codebase that results is functional but structurally incoherent, and iterating on or scaling it wastes time and tokens. Sooner or later, in the guide's account, the code collapses and forces a rebuild from scratch.